**Raising the auto-compact window from 400k to 1M**

A larger auto-compact window is one remedy when Claude Code's context fills back up to the limit several times in a row and automatic compaction stops with `Autocompact is thrashing`. First type `/autocompact` at the prompt and read the result. A result of `auto (400k tokens)` is the case where this fix applies: enter `/autocompact 1M` to set the window to 1M, and then resend the prompt you were working on.